Suppose an agent connects to an MCP server with many tools and you would rather not load them all up front. Anthropic faced this case with a public GitHub MCP server on an earlier Claude model, and deferring the server's toolset cut cost at unchanged accuracy. One configuration left the server unused: no run called its tools when they were deferred and the request lacked a tool search tool. The setting that defers the toolset goes on the Claude API's MCP connector:

```text
default_config: {defer_loading: true}
```